# Code review: fetching a deployment run on Claude Platform on AWS

A teammate submitted a shell command meant to read one deployment run, which is the record of a single Claude Managed Agents deployment execution. The team works on Claude Platform on AWS.

```bash
curl https://api.anthropic.com/v1/deployment_runs/$DEPLOYMENT_RUN_ID \
    -H 'anthropic-version: 2026-10-21' \
    -H 'anthropic-beta: managed-agents-2026-04-01' \
    -H "Authorization: Bearer $ANTHROPIC_API_KEY"
```

**Path and method: keep.** The beta Get Deployment Run operation is `GET /v1/deployment_runs/{deployment_run_id}`, and it retrieves a single run. The submitted path matches.

**Host: change.** The command targets the Claude API. Claude Platform on AWS uses `aws-external-anthropic.$AWS_REGION.api.aws`.

**Authentication: change.** The AWS request has no bearer API key. It is signed with SigV4 through `--aws-sigv4`, takes the access key and secret through `--user`, and sends the session token in `x-amz-security-token`.

**Workspace: add.** The endpoint lists three optional headers. `anthropic-version` and `anthropic-workspace-id` are strings, and `anthropic-beta` is an array of AnthropicBeta values. The submission sends the version and beta headers. The AWS example request also sends `anthropic-workspace-id`, so the revision includes it.

Revised command:

```bash
curl https://aws-external-anthropic.$AWS_REGION.api.aws/v1/deployment_runs/$DEPLOYMENT_RUN_ID \
    -H 'anthropic-version: 2026-10-21' \
    -H 'anthropic-beta: managed-agents-2026-04-01' \
    --aws-sigv4 "aws:amz:$AWS_REGION:aws-external-anthropic" \
    --user "$AWS_ACCESS_KEY_ID:$AWS_SECRET_ACCESS_KEY" \
    -H "x-amz-security-token: $AWS_SESSION_TOKEN" \
    -H "anthropic-workspace-id: $ANTHROPIC_AWS_WORKSPACE_ID"
```

`AWS_REGION` appears twice in the revision, once in the hostname and once in the signing string. The name `aws-external-anthropic` also occurs in both places.